A real-estate listing generator has run in the same Claude Platform workspace for a long time. Its developer now wants the data encrypted with the company's own AWS key and assumes that the key will cover everything already stored there. With customer-managed encryption keys (CMEK) on AWS KMS, that assumption is wrong: existing data stays under Anthropic's key.

On Claude Platform, the setup needs a workspace that retains data, and a new one is the ideal choice for exactly this reason. The developer should prepare a fresh data-retaining workspace for the key in place of the long-running one.

Claude Enterprise has a different item to check in advance. Some features turn off or change with CMEK, so an organization on that product should learn which ones before starting.